**Briefing: Mary, a plugin in the Claude Marketplace**

Mary is a plugin that appears in the Claude Marketplace at claude.com/marketplace/plugins/mary, where an "Add to Claude" link accompanies the entry. Its tagline reads "Organise, extract, draft, and verify the facts of your matter." The word "matter" is the listing's term for the subject whose facts the user is working on.

**What it is for.** With Mary, a user can extract the complete fact record of a matter, interrogate that record and verify it, all directly from Claude.

**What the listing claims about answers.** The marketplace description makes a specific promise about where Mary's answers come from: "Every answer comes from your documents with the source cited, including what was left out, and why." That sentence makes three claims. Answers are drawn from the user's own documents, each one carries a citation, and each one accounts for omitted material along with the reason for the omission.

**What it includes.** Mary lists 17 tools, given here in alphabetical order:

1. `analyze_bank_statements`
2. `ask_fact_explorer`
3. `assistant_reply_to_elicitation`
4. `assistant_wait_for_run`
5. `create_chronology`
6. `draft_document`
7. `export_workspace`
8. `get_audit_trail`
9. `get_document_index`
10. `get_draft_templates`
11. `get_matter_summary`
12. `get_workspace`
13. `query_workspace`
14. `render_search_results`
15. `render_workspace`
16. `search_matters`
17. `search_workspaces`

The marketplace entry gives these tools by name only.